An orchestra's librarian uses an agent to draft program notes for the whole season, and it keeps halting at its spending ceiling. The developer's idea is to switch the ceiling off for tonight and put it back tomorrow.

Claude Managed Agents (beta) does not allow the second half of that plan. Passing `"budget": null` in a session update removes the session budget permanently, and that session can never be given a new one. Headroom with a ceiling still in place comes from changing `max_list_cost`, the cap on the session's spend at public list rates:

```python
client.beta.sessions.update(
    session.id,
    budget={
        "type": "limit",
        "max_list_cost": {"amount": "1500", "currency": "USD"},
    },
)
```

This Python call sets the cap to $15, because `amount` is a string of US cents. The value must be strictly greater than the list cost already consumed, and the cap can be changed again later.